# Why a group member may still lack CVP access in Claude Enterprise

Priyanka, Primary Owner of a bank's Claude Enterprise organization, is giving her incident responders looser cyber safeguards. Partway through, a screen asks her to choose individual people, and she is tempted to tick every name.

She is assigning the Cyber Verification Program (CVP), which adjusts Claude's cyber safeguards for verified security professionals. In Claude Enterprise, only people whose role type is "Custom" get CVP access. The step titled **Choose who changes to Custom**, when it appears, is where an Owner or Primary Owner selects the people who should get access.

The change has a side effect: people on "Custom" have only what their custom roles give them. Priyanka should therefore select just the responders who need the program, and check what their custom roles include.